Company Lookalike is a feature of Enrichley, a B2B lead plugin on the Claude marketplace. According to Enrichley's listing, the feature needs one customer website as its input. It analyzes what that business actually does, and then it finds similar companies and scores them. Enrichley says this approach goes beyond broad industry labels and keyword filters.